**Q: My Claude Code plugin has one skill that needs docs, sample code, a couple of runnable tools and a template. Where does each piece go?**

The component-patterns reference in the plugin-structure skill (part of the plugin-dev plugin in anthropics/claude-plugins-official) covers this case under the name "Skill with Rich Resources". Everything lives inside the one skill directory. SKILL.md is the overview and tells when each resource should be used. Detailed guides go in `references/`, which are loaded as needed. Copy-paste code samples belong in `examples/`, executables such as test runners in `scripts/`, and templates or configurations in `assets/`. The reference's own illustration is an `api-testing` skill with a core SKILL.md of 1500 words, plus files like `references/graphql-guide.md`, `examples/basic-test.js`, `scripts/run-tests.sh` and `assets/test-template.json`.